A veterinary clinic group has Claude copy appointments into a decades-old desktop calendar by controlling the screen, keyboard, and mouse. After the developer changes the model to Claude Haiku 5.5, every run stops with a 400 error before the first click.

The request still names the computer use tool as `computer_20250124`, and that version returns a 400 error on Claude Haiku 5.5. At the model's launch on October 7, 2026, the replacement depended on where the request was sent:

| Platform | Use |
|---|---|
| Claude API | `computer_toolset_20260801` toolset |
| Google Cloud | `computer_toolset_20260801` toolset |
| Amazon Bedrock | `computer_20251124` |

The clinic group calls the model through Google Cloud, so its developer switches to `computer_toolset_20260801`. A later move to Amazon Bedrock would mean changing to `computer_20251124`.